Not every part of the wait on a Claude API request shrinks when the prompt is rephrased. A team that plans to spend time on wording should first learn which portions of its own application's wait are within reach of that change and which are outside it. The `/claude-api latency-optimize` workflow answers this for the specific code before suggesting any wording experiments, and it draws that answer from its Output tokens lever.